Claude Tag runs a one-to-one Slack DM on the sender's own Claude account when that member has connected one, and the DM bills to that person's seat. The seat has to qualify for the DM to work. One option is a seat that includes Claude Code. The other, on the Enterprise plan only, is Cowork access on a **Standard** seat or on a usage-based **Chat** seat. Claude Tag itself is offered on Team and Enterprise plans.